Reusing a container from one request to another in the Claude Messages API depends on passing an identifier for that container. Developers have two ways to express it: they can give a string, or they can give an object of type `ContainerParams`. Both forms are valid values of the type called `MessageCreateParamsContainer`, described in the reference as a "Container identifier for reuse across requests."